`AnthropicVertex` and the AWS, Bedrock and Foundry clients in the v1 TypeScript SDKs for Claude take only their own platform's credentials. Any credential option that they don't authenticate with triggers an `AnthropicError`, matching what `AnthropicGoogleCloud` did already. Python SDK v2 is more lenient in one case: `AnthropicAWS` accepts both values below without an error and sends the key.

```python
client = AnthropicAWS(api_key=key, auth_token=token)  # sends the key
```